**Making Claude confirm passing tests before it finishes**

To keep Claude Code from finishing until the unit tests are verified, two pieces are needed. One is an allow rule like `Bash(npm test *)`, without which the test command is denied. The other is a handler whose subagent runs `npm test` and reads the results, with `$ARGUMENTS` standing in for the hook input JSON. That handler is an agent hook, an experimental type, registered on the `Stop` event:

```json
{"hooks": {"Stop": [{"hooks": [{"type": "agent", "prompt": "Verify that all unit tests pass. Run `npm test` and check the results. $ARGUMENTS", "timeout": 120}]}]}}
```